"I added a new API secret for the parking-payments agent, and I can't find the value in the server's database. Was it lost?" The developer asking this had inherited a self-hosted Claude Managed Agents server whose settings file contains:

```yaml
secret_store:
  type: aws_secrets_manager
  region: us-east-1
  prefix: cma-server/prod/
```

The database is the wrong place to look. With a `secret_store` section, the server writes the secret of each new vault credential (a stored secret that an agent uses) to the configured secret manager. It uses names under the `prefix`, which you reserve for the server. The database keeps only a reference to the secret.

Here the value is in AWS Secrets Manager, under `cma-server/prod/`. Leave that prefix alone: after a change to `prefix`, the server no longer finds the secrets that it wrote before, until the old value is restored.